**Letting Claude call an image tool until it has an answer (Python SDK)**

A tool-using exchange over an image repeats the same steps: Claude requests a region, your code crops and magnifies it, the result goes back, and the cycle continues until an answer arrives. It also needs a cap so that it cannot run forever. The Claude Cookbook zoom-tool notebook, published November 22, 2025, hands this cycle to the Anthropic Python SDK. The SDK executes the zoom function on each request, returns the crop to Claude, and stops at an answer or at the `max_iterations` limit. The beta method that does this work is `client.beta.messages.tool_runner`.